On his first on-call shift, a junior engineer at a logistics firm is paged because meeting creation through Zoom has started failing. He has no idea where to look first and wants an order of checks to follow.

The REST API common-errors reference in the partner-built Zoom plugin, part of the anthropics/knowledge-work-plugins repository, gives seven quick diagnostic steps in this sequence:

1. Check the HTTP status code.
2. Read the error message.
3. Check the Zoom error code.
4. Verify authentication.
5. Check rate limits.
6. Test with Postman.
7. Check Zoom's status page at status.zoom.us.

The first three steps use what the failed response already contains. Steps four and five examine the token, its scopes and the remaining request allowance. The last two look outside his application: Postman separates a code issue from an API issue, and the status page reports on Zoom itself.